**Q: Will individual salaries or staff details show up in the close packet Claude puts together?**

They will not. The month-end-prep skill in Anthropic's Small Business plugin lists what never enters the close packet: employee names, rates, hours, deductions, home addresses, or any per-person amount. The payroll connector, Gusto or QuickBooks Payroll, does return those details, but the close does not need them and does not reproduce them. Payroll appears in the skill's example as monthly totals instead, namely the number of runs, gross pay, employer taxes, net pay and a contractor figure, set against the ledger's payroll expense.